**Q: Which of Claude's server-side tools is safest to build on if I might switch clouds later? And which is the riskiest?**

Tool search is the portable one. Of the five server-side tools (web search, web fetch, code execution, tool search and the advisor tool), it alone is GA on all five platforms: the Claude API, Claude Platform on AWS, Amazon Bedrock, Google Cloud Vertex AI and Microsoft Foundry. It is also the only one of the five that Bedrock offers. One catch applies there: on the `bedrock-runtime` endpoint, tool search works through the InvokeModel API and not through Converse.

The advisor tool sits at the opposite end. It is in beta and exists only on the Claude API and Claude Platform on AWS, so a move to Bedrock, Vertex AI or Foundry would lose it.